**To save effort, could I edit the Argo CD Application of our live MCP tunnel stack and point it at the second install? This is Claude Enterprise.**

Don't. If you reuse the Application that belongs to a running tunnel stack, that stack gets replaced, so you'd lose the live one instead of gaining a second.

Create a new Application for the new install. Name it with the install's name, the one from the step where you stored the connect token, and set its destination to the namespace with that same name. From there, pin the chart you verified, add your values under `helm.valuesObject` in the `source` block, and sync.